Someone who wants to request leave, keep track of attendance, handle hiring and onboarding, or file expenses without leaving Claude has a marketplace plugin for those tasks, provided the work lives in the Darwinbox HR platform. The plugin is named Darwinbox. According to its Claude marketplace listing, it covers these jobs "and more" and relies on each person's existing Darwinbox permissions.